**I had the PR number in my Claude Code status line, and it disappeared right after we merged. Also, we're moving to GitLab. Will this still work?**

The disappearance is by design. Claude Code puts a `pr` object in the status line JSON only while it finds an open pull request or GitLab merge request for the current branch, and removes it once that request merges or closes.

GitLab merge requests are covered in Claude Code v2.1.234 or later: `pr.number` holds the merge request number and `pr.kind` is `mr`. GitHub pull requests have no `pr.kind`. Treat `pr.review_state` and `pr.kind` as optional, since either can be absent while `pr` is present.

```bash
jq -r '.pr.review_state // empty'
```